**Which year "last quarter" refers to in a MYOB estimate**

An accountant reviewing a quarterly estimate has to know whether it rests on a financial year or a calendar year when the two do not match, so Claude is instructed to state the basis in that case. The default reading of "FYTD" and "last quarter" is the financial year, and the owner can override it. The dates are worked out a single time ahead of the MYOB profit and loss pull and applied from then on. This date handling is specified by tax-season-organizer, a skill of Anthropic's Small Business plugin.